For paid advertising work inside Claude, the Claude marketplace lists a plugin whose description presents it as a paid media agent. According to that description, it handles tasks such as diagnosing performance, building reports and editing Meta and Google campaigns. The plugin is GoMarble, and its listing opens with the words "GoMarble's paid media agent inside Claude."